Deleting a transcript is up to you in Claude Managed Agents (beta): a session is a stateful resource, and its transcript is kept until you remove it. Managed Agents, together with the custom tools that a self-hosted sandbox worker runs from your code, is ineligible for zero data retention (ZDR). One case is carved out, which is self-hosted Managed Agents under Legacy ZDR.